**The Claude Tag API base path**

`https://api.anthropic.com/v1/organizations/claude_tag` is the prefix for every channel and workspace path in the Claude Tag API, the beta API that organizations on a Claude Enterprise plan use to set up Slack channels for Claude and change their settings. Short forms such as `GET /slack_channels` or `POST /slack_workspaces/{id}` are appended to that prefix. For example, the full address for listing workspaces is:

```text
https://api.anthropic.com/v1/organizations/claude_tag/slack_workspaces
```